Organizations that keep creating workspaces usually want new ones traced without editing the OpenTelemetry destination each time. Two of the **Workspaces** options on a Claude API destination do this. Full coverage, counting the Default Workspace and future workspaces, is **All**. The same coverage with some workspaces left out is **All except**, and you name the exclusions in the search box below the options. A fixed list, chosen in that same box, is **Selected**, which covers nothing beyond the workspaces on it.